A telemetry destination in Claude Platform causes Anthropic to send traces of your organization's Claude Platform activity to the third-party provider's OTLP/HTTP endpoint that you specify. This is done in accordance with your provider terms and access controls. Once the traces are delivered, the service you chose holds them outside Anthropic, and that service's retention and access controls apply.